**Small startup, no account rep that I know of. How do we get HIPAA-ready access to the Claude API?**

You may be able to do it yourself. Eligible organizations can enable HIPAA readiness directly in the Claude Console under Anthropic's standard Business Associate Agreement (BAA), and enablement is permanent. The second path is for organizations that require a negotiated BAA, which work with their account team; the Anthropic sales team is the contact for a custom BAA.

Check one thing first: the self-serve Console configuration isn't available to an organization with a zero data retention (ZDR) arrangement. Anthropic's HIPAA Implementation Guide at https://trust.anthropic.com/resources explains how the BAA applies in that case. Both paths are closed if Anthropic has a record that your organization doesn't process protected health information (PHI).